**Q: I remember delta streaming for Managed Agents arriving in the C# SDK at the end of June 2026. That included threads, didn't it?**

Not yet at that point. Version 12.34.0 (2026-06-30) of the Anthropic C# SDK added Managed Agents event delta streaming. It also brought agent overrides, reverse pagination, vault credential injection scoping, and agent and deployment webhook events.

Threads delta streaming came about three weeks later, in version 12.37.0 (2026-07-22), together with Managed Agents model effort and initial session events. For delta streaming on threads, or for either of those two companion features, use 12.37.0 or later.